A firmware-debugging tool has open investigations whose reasoning was produced by Claude Mythos Preview. The developer is picking a successor model and reaches for Claude Mythos 5.2, expecting a model with the same family name to continue the train of thought.

The family name isn't the test. Whether a Claude model can use thinking blocks, the reasoning from earlier turns that the code sends back, depends on the pair of models involved. A switch from Claude Mythos Preview keeps the reasoning only if the conversation moves to Claude Fable 5 or Claude Mythos 5. Claude Mythos 5.2, Claude Mythos 5.1, and every other destination can't read those blocks.

To keep the investigations' reasoning in play, change the model ID to Claude Fable 5 or Claude Mythos 5 and resend the full conversation. With any other choice, the API drops the blocks unbilled and Claude answers without them.